**Which Anthropic API covers audit and governance of how our company uses Claude?**

*I'm new to the platform and only need to know what to look for.*

Look for the Compliance API. It exists for compliance, audit, and governance work, and it gives you programmatic access to your organization's Claude activity, chats, files, projects, sessions in Claude apps, and users.

Don't expect every caller to see all of that. The type of credential you hold and the scopes on it decide what you can reach. Any key with the `read:compliance_activities` scope reads the Activity Feed, the record of activity events. Most other endpoints require a Compliance Access Key with the relevant scope. The chat, file, project, and session data is served for Claude Enterprise only.